**Q: 403 on Linked billing status check and unlink. Token is valid. Causes?**

There are two, and they apply equally to `GET /v1/user_profiles/{id}` (the status check) and `POST /v1/user_profiles/{id}/unlink` in the Claude Platform OAuth beta.

First, the caller isn't the operator service account of the app whose client ID you sent in `oauth_app_id`. If you run two apps, for example, make sure that the token and the client ID belong to the same one.

Second, the caller is the right operator service account, but the token it presents is limited to one session. Use a token of that account without that limit.

A missing or invalid credential, or a federation rule that lacks `workspace:developer`, produces `401` instead, so those aren't the explanation for a `403`.